A help desk product sorts incoming tickets into billing, shipping or returns. To get a bare label back, the developer wrote "Category:" as the start of Claude's answer and let the model finish the line. On a Claude 4.6 model those calls now come back as 400 errors.

Writing the start of the answer is a prefill, and Claude 4.6 and later models and Claude Mythos Preview don't support prefill on the last assistant turn. For classification, the Claude API has two replacements.

One is a tool with an enum field, meaning a field restricted to a fixed list of values. The developer lists the valid labels there: billing, shipping and returns. The other is structured outputs, the feature designed to make Claude's responses follow a given schema. Either route replaces the "Category:" text, which should be deleted from the end of the conversation.